While testing a bot that presents auction lots to remote bidders, Chidi sees 6002 and 6003 in his output and, on a separate run, 7001. He wonders whether all three concern content sharing.

Two of them do. In the Zoom Video SDK for Linux, the `ZoomVideoSDKErrors` enum has five share errors, numbered 6001 to 6005, followed by one separate code. The API reference in the Zoom plugin (Anthropic's `knowledge-work-plugins` repository) lists them this way:

```cpp
// Share errors
ZoomVideoSDKErrors_Session_Share_Error = 6001,
ZoomVideoSDKErrors_Session_Share_Module_Not_Ready = 6002,
ZoomVideoSDKErrors_Session_Share_You_Are_Not_Sharing = 6003,
ZoomVideoSDKErrors_Session_Share_Type_Is_Not_Support = 6004,
ZoomVideoSDKErrors_Session_Share_Internal_Error = 6005,

ZoomVideoSDKErrors_Dont_Support_Multi_Stream_Video_User = 7001,
```

Chidi's 6002 is `Session_Share_Module_Not_Ready` and his 6003 is `Session_Share_You_Are_Not_Sharing`. The remaining share codes are `Session_Share_Error` (6001), `Session_Share_Type_Is_Not_Support` (6004) and `Session_Share_Internal_Error` (6005). His 7001 is `Dont_Support_Multi_Stream_Video_User`, which stands apart from the `Session_Share_` group as the last entry in the enum.